Before Claude can look through someone's recent email for event details, it needs access to the inbox. That access depends on two settings: an integration enabled in the connectors directory, and the matching toggle switched on in the chat bar. The integration to enable is Gmail. Once it is active in both places, Claude is able to pull out event-related details and put the logistics in order.